A project manager who scripts on the side, Ravi, is writing a Claude Code plugin command that creates and searches Asana tasks. He wants those tools approved in advance and is tempted to approve everything from the server in one line.

A command can pre-allow Model Context Protocol (MCP) tools by listing their full names in the `allowed-tools` field of its frontmatter, the settings block at the top of the file:

```markdown
---
allowed-tools: [
  "mcp__plugin_asana_asana__asana_create_task",
  "mcp__plugin_asana_asana__asana_search_tasks"
]
---
```

The one-line version exists as a wildcard:

```markdown
---
allowed-tools: ["mcp__plugin_asana_asana__*"]
---
```

The plugin-dev mcp-integration skill says to use the wildcard sparingly, and its best practice is to pre-allow specific tools, not wildcards, for security. Ravi's command needs only two tools, so he lists both by name.